The finance lead at a Zoom reseller spends hours collecting invoices, order details and price lists by hand and wants them pulled into one report. The Zoom plugin for Claude lists the fitting permission in its classic OAuth scopes reference, under ZoomCommerce: `zoom_commerce:read:admin`, described as "Zoom commerce API read access for account admin". This scope, a named permission requested through OAuth, is associated with APIs that retrieve a Zoom partner's quotes, orders, deal registrations, campaigns, paid and trial subscriptions, subscription changes and associated accounts. It also covers invoices and billing documents for a distributor or reseller, including the PDF for a billing document ID, plus files attached to quotes or deal registrations, the Zoom Product Catalog and the pricebook as a downloadable file. The reference is in Anthropic's knowledge-work-plugins repository.